After switching a shipping-label extractor to a lower-priced Claude model, a logistics developer sees the API bill go up. Logs show more rejected outputs, more second attempts and a few wrong addresses that reached the warehouse.

On the Claude API, a cheaper model that fails a task is charged in three layers. It still bills the tokens of the failed attempt. It then bills the retry. Finally, the business pays whatever the failure costs downstream, which here means relabeling and reshipping parcels. A lower per-token price can therefore produce a higher total cost.

The fix is to measure cost per completed task. The developer should add up failed attempts, retries and downstream handling, then divide by the labels extracted correctly. Model choice is a tradeoff lever that exchanges cost for intelligence, so it should be judged on that full figure.